# Design note: limits for long-running async-tools scripts

**Context.** A batch job runs in a Claude Managed Agents session with async tools (beta, header `managed-agents-2026-04-01`). The agent starts scripts, and each script does its work through tool calls. This note records which limits shape the design.

**Values stay the same.** Async tools alter a single limit value: the time limit for a call that becomes an MCP Task. The span of counting matters more. Limits on a script's output and on its calls' results accumulate over the script's entire life, so a long-lived script has to keep both modest.

**Per-call time.** A `bash` call has about 5 minutes. An MCP tool call has about 4, or about 5 if the MCP server keeps streaming its response. Other tools run by `EnvironmentWorker` or the session tool runner are limited to 325 seconds in the latest SDK version. A custom tool call that our code answers without either helper carries no time limit of its own. Longer shell steps get split into several calls.

**Memory.** The server caps what a thread's open scripts use together, counting each script, its data and its open calls. The cap can be lower while other threads or sessions use a lot of memory, so a successful test run doesn't establish a safe size. Beyond the cap, the server ends one or more scripts, closes their open calls and gives the agent an error. The script that ends might not be the one that crossed the line.

**Turns.** Sending a new message doesn't reset turn limits while scripts are open. Unless a stop ends it, a turn lasts until no script is open, and messages that the agent reads in the meantime continue it.